`entry.downloadable()` tells Anthropic Java SDK code whether an entry in a Managed Agents session's file list is downloadable. The check matters because `client.beta().files().list` with `scopeId` also returns the files you mounted into the session. Calling `.orElse(false)` on the result treats a missing value as not downloadable, and the loop skips such entries.

```java
var page = client.beta().files().list(FileListParams.builder()
    .scopeId(session.id())
    .addBeta("managed-agents-2026-04-01")
    .build());
for (var entry : page.autoPager()) {
    if (!entry.downloadable().orElse(false)) continue;
    System.out.println(entry.id() + " " + entry.filename());
}
```